**Knowing what a latency search left on the table**

Crossing every latency lever with every other is unaffordable on a real eval, so some options for a Claude API workload go unmeasured. Each of them is written down with two figures, how large its effect is expected to be and what testing it would cost. That applies to untried levers, unrun model-effort-thinking configurations and uncrossed combinations of changes. The list belongs in the report of a measured latency-optimization search, whether the plan finished, the target was met, the budget ran down or the work was stopped.